**Q: One user message per tool result, or all of them bundled? I'm managing the Claude conversation history by hand in Python.**

Bundle them. When a Claude API turn ends with `stop_reason` `tool_use`, each `tool_use` block needs its own `tool_result` entry, matched through `tool_use_id`. Calls you rejected get an entry too, with `"is_error": True` added. Append the assistant turn first, then a single user message that holds the whole list:

```python
tool_results = []
for block in tool_uses:
    # validate block.input here; run_tool is your own function
    tool_results.append({"type": "tool_result", "tool_use_id": block.id,
                         "content": run_tool(block.name, block.input)})

messages.append({"role": "assistant", "content": response.content})
messages.append({"role": "user", "content": tool_results})
```

A rejected call's entry looks like `{"type": "tool_result", "tool_use_id": block.id, "is_error": True, "content": "path escapes the project root"}`.